Elena, a technical writer, pasted a shell line from an old terminal log into a custom command she keeps for Claude Code. The line looks fine in her editor, yet the command now refuses to run it.

A change in Claude Code 2.1.290 accounts for this kind of refusal. Skills and custom commands can include a `!` shell command, and since that release they refuse one that contains raw control characters other than tab and newline. Tabs and newlines do not trigger the refusal; other raw control characters do. The refusal comes with a message that shows where those characters are, so Elena reads the message, finds the spots it points to in her pasted line, and deletes the stray characters from the `!` command.